**I'm building a tutoring app where students may disappear for a whole semester. If I use Message Threads in the Claude API, will the same thread always be waiting when they return?**

Don't design around that assumption. A thread in Message Threads has a limited life: certain things bring it to an end, and there are rules for how long one lasts. Your app therefore needs a plan for the student who comes back after the thread is over. Replay is also part of how threads work, so learn it together with the ending conditions. Before you settle the design, get three specifics from the Message Threads documentation on Claude Platform: what ends a thread, how long a thread lasts, and how replay behaves.